Stopping or resuming Anthropic's feature, tip, and offer emails for a Claude Enterprise organization takes Owner-level access. Three kinds of people qualify: Owners, Primary Owners, and members whose custom role includes Owner access. The control they use is named "Email updates from Anthropic." If you are an Owner and cannot find it, reach out to Support, because it isn't offered to every Enterprise organization.